# Choosing which tool calls run after a stopped turn

To decide for yourself which tool calls execute when a turn on an Anthropic Go SDK message thread (beta) stopped early, complete the turn with `Send`, then respond to its calls found in `thread.Messages()`.

```go
msg, err := thread.Send(ctx, anthropic.BetaMessageThreadSendParams{})
history := thread.Messages()
```

The empty `Send` resumes under the `resumption-2026-10-08` beta with `Resumption` enabled. Avoid a new tool runner here: it would also run the turn's earlier calls, absent from its returned message, even those an earlier runner left with `break`.